**Self-hosted Claude Managed Agents versus self-hosted sandboxes**

Self-hosted Claude Managed Agents goes further than self-hosted sandboxes: the organization runs the whole Managed Agents service on its own infrastructure. Agents, sessions, and session history are stored there too. The server directs model requests to whichever provider the organization picks, with Anthropic as the default. Anthropic launched the offering on November 12, 2026, and organizations request access by contacting their Anthropic account team.